**I wanted to test our sign-out script safely, so I ran it against my own account, then against our primary owner's. Both failed! Is my key too weak?**

A stronger key wouldn't help. The Claude API's Sign Out User endpoint (`POST /v1/organizations/users/{user_id}/sign_out`, in beta for Claude Enterprise organizations) always refuses those two targets, each with HTTP `400`:

- `cannot_sign_out_self`: the member is the user that your API key or token belongs to.
- `cannot_sign_out_primary_owner`: the member is the organization's primary owner, whom no API key or token can sign out.

The code appears in `error.details.error_code` of the response body. If you test against another member, remember that the call ends their sign-in sessions wherever they use Claude, including other organizations and individual plans.